**Which betas does the SDK handle for me?**

*Python SDK, self-hosted Claude Managed Agents, Files API preview. My session calls have always worked without naming a beta. Will file support be automatic too?*

Only the Managed Agents beta is automatic: SDK session calls add it for you. The files beta, `self-hosted-files-2026-12-09`, is yours to supply, and you pass it with every call rather than configuring it once on the client. A shared list keeps that tidy:

```python
betas = ["managed-agents-2026-04-01", "self-hosted-files-2026-12-09"]

for file in client.beta.files.list(scope_id=session_id, betas=betas):
    print(file.filename)
```

Here `client` points at your own server, since the hosted service refuses the files beta. A file request that omits it gets a `400` error from your server.